**Q: I keep a second terminal open for git. If I commit or check out a branch there, the Claude Code `/diff` pane should notice without me reopening it, right?**

Yes, as long as the pane is open. While it is open, the `/diff` pane polls the repository's HEAD, so a commit or checkout made elsewhere, such as in your second terminal, shows in it too.

That polling is in addition to the refreshes that Claude's own work triggers. The pane, which the built-in `diff` mod provides to show the session's uncommitted changes, refreshes as Claude edits files and as it runs shell commands.